**Q: A teammate says any MCP server connecting mid-session blows away the Claude Code prompt cache. One of mine is slow to start. Should I wait for it before typing?**

You don't need to if tool search is deferring your MCP tools, which is the default on supported models. With deferred tools, Claude Code fixes the tool list at the conversation's first request and keeps it for the entire conversation. A server can connect or disconnect later without disturbing anything cached.

Your slow server is still usable. If it finishes connecting after the first request, its tools arrive as deferred definitions that Claude loads on demand. Your teammate's warning applies when tool search is off or unavailable, because tools then load upfront and adding a definition invalidates the cache.